A volunteer who maintains a neighborhood council's website embeds the monthly public meeting in a web page. Latecomers email him screenshots with numbers he doesn't recognize, and he needs to know who can let them in.

The error-code reference for the Zoom Meeting SDK for Web, part of the Zoom plugin for Claude in Anthropic's knowledge-work-plugins repository, explains four such codes.

Code `4004` MEETING_ENDED means the meeting has ended, and an ended meeting cannot be joined. Code `4005` MEETING_CAPACITY_REACHED means the meeting is full, and the host needs to increase capacity. Code `4006` MEETING_LOCKED means the meeting is locked, and the host must unlock it to allow joins. Code `4007` REJECT_BARRIERS is an information barriers rejection, and the solution is to contact the admin about policies.

So `4005` and `4006` go to the host, `4007` goes to the admin, and `4004` means the resident missed it.